**`with-network-secrets` in cloud environment setup scripts**

`with-network-secrets` goes in front of a command in a cloud environment setup script for Claude Code on the web. The command that follows can then use the environment's network secrets, for example for your company's own registry. Claude Code 2.1.353 added it on December 18, 2026.

```bash
with-network-secrets <command>
```